Champions in a Claude rollout, the adopters who build and demo workflows for their departments, should receive five things from admins. The first is permission to create Skills (instructions that tell Claude how to do a task); admins can also consider turning on peer-to-peer Skill sharing for the pilot group. The others are a 30-minute orientation on skills, plugins and the governance model in use, a Slack channel or Teams group where champions across departments share what works, access to Anthropic's pre-built plugins as starting points, and recognition for their contributions.